**Allowed characters in Inference hooks header names and values**

Header names entered under **Custom request headers** in Claude Enterprise Inference hooks use standard HTTP token characters, with `-` in place of `_`. Header values must be printable ASCII. Names also can't collide with the reserved set: request-framing headers such as `Content-*` and `Host`, proxy and cookie headers, client-address headers such as `X-Forwarded-*`, the `webhook-*` signature headers, and anything with the `X-Anthropic-*` prefix. These headers travel with each verdict request to the AI security server.